Where is the off switch? A developer of a gardening advice app is searching the Claude Console for a way to disconnect the company's Amazon S3 bucket from one Claude Platform workspace.

The workspace uses customer-owned storage with Enterprise Frontier Safeguards (EFS), which is in beta, and the control is on that workspace's Data retention page at https://platform.claude.com/data-controls/retention. The page shows a set of cards. The developer selects any card other than **Enterprise Frontier Safeguards** and saves, and the bucket comes off the workspace. A workspace that no longer sends Sealed Safety Data to the bucket leaves EFS.

The choice of card matters: by default, picking **Anthropic managed** switches Anthropic Human Review back on. Before making the change, the developer should respond to the workspace's open Safety Cases and wait until they close, or Anthropic might not read the response file.